`deployment_run.succeeded` in Claude Managed Agents webhooks (beta) means that a scheduled run created its session. To follow the session's work, subscribe to its session events or fetch the deployment run for its `session_id` (`sessionId` in the Java SDK, `sessionID` in PHP, `SessionID` in C# and Go). `deployment_run.failed` means the scheduled run did not create a session, and fetching the deployment run gives the error details.